A reviewer at a company developing an implant wants to know whether a generated draft is checked for contradicting itself or for using drug language about a device. The draft comes from the clinical-trial-protocol skill in the anthropics/healthcare repository, and the quality checks for Step 2 (Protocol Foundation) address both concerns.

Before finalizing, Claude is told to verify that the synopsis table matches the objectives/endpoints table. It must also confirm that the study design rationale references the findings of Phase 1, the skill's earlier research step, and that the background section draws extensively on that research. A further check confirms that intervention-specific terminology is used correctly, device versus drug. This matters because the skill handles both medical devices (IDE pathway) and drugs (IND pathway). The reviewer can read the draft against these same four points.